The Couchbase plugin, according to its Claude marketplace listing, lets a user connect to a live Couchbase cluster and work with it in several ways. The user can explore data, write and run SQL++ queries, optimize queries and GSI indexes, and design data models. The listing says this work is "grounded in your real cluster via the Couchbase MCP server," the server component that comes with the plugin.